**`claude_science_package_mirror_pip_index_changed`**

In the Compliance API feed at `GET /v1/compliance/activities`, `claude_science_package_mirror_pip_index_changed` is an update type inside a `ClaudeOrganizationSettingsUpdated` activity. It records a change to the Claude Science package mirror setting for the Python (pip) package index. The string values are the HTTPS URL of the organization's pip index mirror, while null means none is set. A removal, with a placeholder address, looks like this:

```json
{
  "type": "claude_science_package_mirror_pip_index_changed",
  "current_value": null,
  "previous_value": "https://mirror.example.com/pypi"
}
```